`option.WithJSONSet()` writes to the JSON body, and `option.WithQuery()` writes to the query string. Both are request options in the Anthropic Go SDK that send a Claude API parameter which is undocumented, so the parameter's destination decides which one to pick. This body example uses made-up `Foo` types, with `params` as a `FooNewParams` value:

```go
client.Foo.New(context.Background(), params, option.WithJSONSet("data.last_name", "Doe"))
```

If the parameter belonged in the query string, the call would pass `option.WithQuery()` instead.